**Code review: a Claude Code launcher and status line script**

The pull request under review adds two shell scripts.

```bash
# launch.sh
export OTEL_METRICS_INCLUDE_ENTRYPOINT=true
claude --strict-mcp-config --agents "$AGENTS" --fallback-model "$FALLBACK"
```

```bash
# statusline.sh
printf '%s\n' "$TEXT" | cut -c1-80
```

**On the `export` line.** Keep it. Claude Code 2.1.152 (May 27, 2026) added the session entrypoint as the OpenTelemetry metric attribute `app.entrypoint`, and the attribute was opt-in through exactly this variable. Our usage chart groups by it.

**On `--strict-mcp-config` with `--agents`.** The agent definitions in `$AGENTS` contain inline `mcpServers`. Whether those survive depends on the version. Claude Code 2.1.153 (May 28, 2026) stopped the flag from stripping inline `mcpServers` out of explicitly passed definitions, whether they came from `--agents` or the SDK `agents` option. Earlier versions stripped them. Please state 2.1.153 as the minimum. That release also surfaced a visible warning when a subagent's MCP server was blocked, so watch for one in testing.

**On `--fallback-model`.** Approved, with a note for teammates. As of 2.1.152, when the primary model was not found, Claude Code switched to the configured fallback for the rest of the session instead of failing every request. A wrong primary model name can thus leave a whole session on `$FALLBACK`.

**On the hard-coded 80.** Change requested. Since 2.1.153, status line commands received `COLUMNS` and `LINES` environment variables so that scripts could size output to the terminal width:

```bash
printf '%s\n' "$TEXT" | cut -c1-"$COLUMNS"
```